Two Anthropic resources can give a learner different advice on the same prompting question, and there is a clear tiebreaker: "Prompting best practices" wins. The reason is that the other resource, an example-filled course in prompt engineering fundamentals, was authored with Claude 3 models in mind. It remains a starting point for interactive learners as long as that rule is kept. This resource is the GitHub prompting tutorial, hosted at https://github.com/anthropics/prompt-eng-interactive-tutorial.